An operations lead named Samira is putting together a short list of AI tools for her department. Her director asked whether Anthropic offers something aimed at the workplace that takes initiative, and she wants the product's name along with the company's own wording.

The name is Claude Duet. Anthropic's Claude download page, at claude.com/download, describes Claude Duet as "A proactive AI agent for work." It appears on the same page that presents Claude's desktop and mobile apps.

That one line answers both parts of the director's question: Claude Duet is described as proactive, and it is described as being for work. In her list, Samira can enter Claude Duet, quote the line exactly, and attribute the description to Anthropic.